After weeks in staging, a retailer's inventory agent is going live. The release manager asks whether it will still be able to request new network access on its own once it serves real work.

Under the `openshell-policy` quickstart in anthropics/claude-quickstarts, it won't. The quickstart governs Claude Managed Agents in NVIDIA OpenShell sandboxes in two phases, and production uses the Run phase, whose question is "Is it held to what we agreed?" Proposals, the mechanism by which a blocked agent asks for a new rule in the staging phase called Discover, are off. A blocked agent stays blocked and says so. The starting policy is frozen and changes only by a reviewed commit, proved in CI against the signed ceiling on network access. The dispatcher and the audit collector run as services, and the reviewer only answers "no".